# Design note: what an approval tool records about listings and failures

**Context.** An internal tool approves Connector Requests, the gathered member requests for a connector in the connector directory, by calling the Admin API endpoint `POST /v1/organizations/connector_requests/{directory_connector_id}/approve`. The endpoint belongs to the Connectors API, which is in beta and requires `anthropic-beta: ce-connectors-2026-09-16`. Only Claude Enterprise organizations can use it. Claude Platform (Claude Console) organizations and organizations with HIPAA readiness enabled cannot.

**Identifying the listing.** A Connector Request has no ID of its own and is addressed by `directory_connector.id`. After a successful approval, the tool stores the response's `directory_connector` object, which describes the connector that members asked for and has this shape:

```json
"directory_connector": {
  "id": "id",
  "description": "description",
  "directory_url": "directory_url",
  "name": "name",
  "type": "directory_connector",
  "url": "url"
}
```

**Connectors that nobody can enable.** HTTP 400 with error code `connector_unavailable` means that the connector cannot be enabled for the organization by either route, the API or claude.ai. Examples include a connector that the directory has stopped listing and one that it does not offer to the organization. The tool does not route these to an owner. It marks them for denial, because denying the Connector Request answers the members who are waiting.

**Other codes to recognize.** Our error mapping has entries for `cmek_key_disabled`, returned with HTTP status 400, and `sandbox_egress_restricted`, returned with HTTP status 403. For both, the tool logs the status and code and shows them to the administrator who ran the approval.